# How to route MCP tool calls to tenant-specific infrastructure

A SaaS platform whose MCP tools act on different customer tenants can expose the tenant ID in an HTTP header. The mechanism comes from SEP-2243 (created 2026-02-04, Final) and applies to the Streamable HTTP transport. The SEP is preserved as a historical record, and authoritative requirements live in the current MCP specification.

**1. Pick a parameter of an allowed type.** The annotation works only on integer, string or boolean parameters. Type `number` is excluded, and integer values MUST stay between −2^53+1 and 2^53−1, JavaScript's safe range. A string `tenant_id` qualifies.

**2. Annotate it.** Adding the `x-mcp-header` extension property to the parameter's schema inside `inputSchema` is an option that servers MAY take.

```json
{
  "name": "query_analytics",
  "description": "Query analytics data for a tenant",
  "inputSchema": {
    "type": "object",
    "properties": {
      "tenant_id": { "type": "string", "x-mcp-header": "TenantId" },
      "metric": { "type": "string" },
      "start_date": { "type": "string" },
      "end_date": { "type": "string" }
    },
    "required": ["tenant_id", "metric", "start_date", "end_date"]
  }
}
```

The property is top-level here, but that is not required. A tenant identifier nested deeper in the schema can be annotated where it sits, because any nesting depth is allowed.

**3. Check the outgoing headers.** A call with `"tenant_id": "acme-corp"` includes:

```http
Mcp-Method: tools/call
Mcp-Name: query_analytics
Mcp-Param-TenantId: acme-corp
```

**4. Route on the header.** The platform reads `Mcp-Param-TenantId` and sends the request to the infrastructure that serves `acme-corp`.